Claude Code's self-hosted Agent Proxy has to find its key, certificates and listening addresses when it runs in a Kubernetes pod, and the example Deployment supplies each one through an environment variable. The key at `/etc/agent-proxy-key/agent-proxy-key` comes from `SELF_HOSTED_AGENT_PROXY_KEY_FILE`. The interception certificate authority at `/etc/agent-proxy-tls/interception-ca.pem` comes from `SELF_HOSTED_AGENT_PROXY_CA_FILE`. For TLS, `/etc/agent-proxy-tls/tls.crt` is named by `SELF_HOSTED_AGENT_PROXY_TLS_CERT_FILE` and `/etc/agent-proxy-tls/tls.key` by `SELF_HOSTED_AGENT_PROXY_TLS_KEY_FILE`. The main listener's address, `:8443`, is the value of `SELF_HOSTED_AGENT_PROXY_LISTEN_ADDR`, and the health listener's address, `:8081`, is the value of `SELF_HOSTED_AGENT_PROXY_HEALTH_ADDR`.